# How to publish an organization announcement in Claude Desktop on 3P

An administrator of Claude Desktop on 3P (third-party mode) can show everyone one closable message with the managed-configuration key `organizationAnnouncement`, available since 5.1231.0. No message appears until the key is set.

1. **Write the title.** `title` is required. It is one line of plain text, up to 80 characters.
2. **Write the body.** `body` is also required and holds up to 1,000 characters of Markdown. Paragraphs, bold, lists and links are supported, and anything else shows as plain text or is left out. A link has the form `[words](address)` with an `http` or `https` address.
3. **Leave out the signature.** The app signs the message "From" and your `deploymentDisplayName`, or "From your organization".
4. **Decide whether to add an `id`.** This optional string controls what happens after a person closes the message. Without it, any change to `title` or `body` shows the message again. With it, only a changed `id` does.

Written as JSON, a finished key looks like this:

```json
{
  "organizationAnnouncement": {
    "title": "Office hours for Claude move to Thursday",
    "body": "Bring your questions to **room 4**. See the [schedule](https://intranet.example.com/office-hours).",
    "id": "office-hours-1"
  }
}
```

Because this message has an `id`, you can correct the room number without showing the message again to people who closed it. Change the value to `office-hours-2` when everyone should see it once more.

In the Admin Console, a group can have its own message. That message keeps the organization's `id` and `placement` (the attribute that chooses between a card and a dialog) unless the group sets its own.

Check both lengths before publishing. When the text is invalid or too long, the app shows nothing, and the log says why.